A developer at a consultancy that builds reporting tools keeps an internal reference sheet of the Claude Platform features the team uses. One column records HIPAA eligibility, and the row for the feature that generates slide decks and spreadsheets from packaged instructions is still blank.

That feature is Agent Skills: modular packages of instructions, metadata and optional resources, including pre-built ones for PowerPoint, Excel, Word and PDF. The correct entry is "Not eligible." Agent Skills are not HIPAA eligible, and the status covers two endpoints: `/v1/skills`, and `/v1/messages` when the request uses `skills`. The row should name both, because the status reaches message requests that use a Skill as well as the Skills endpoint. A zero data retention column would carry the same entry, since Agent Skills are not eligible for that either.